# Per-member configuration of `computer_toolset_20260801`

A toolset groups several member tools under one name. In the Claude API beta Messages reference, the toolset `computer_toolset_20260801` has members such as `triple_click`, `type`, `wait` and `zoom`, and it is configured member by member through an object called `BetaComputerToolsetConfigs`.

**Keys.** The object has one optional field for each member tool. A field's key is the member's name, and that name is the same one carried by the member's `tool_use` blocks. The tool whose calls show `name: "wait"` is therefore configured under the key `wait`.

**Absent keys.** Any member may appear as a key, and none has to. Wherever a member's key is missing, that member's defaults apply. An object that sets only `zoom` leaves `type`, `wait` and the rest on their default settings.

**Unknown keys.** A key that does not name a member is rejected. The reference gives the reason: "the field set is this toolset version's complete member set." A misspelled member name counts as unknown, so it is rejected instead of being treated as an absent key.

**Override objects.** Individual tools have config override types of their own, named after the tool:

| Member | Config override object |
|---|---|
| `triple_click` | `BetaComputerTripleClickConfig` |
| `type` | `BetaComputerTypeConfig` |
| `wait` | `BetaComputerWaitConfig` |
| `zoom` | `BetaComputerZoomConfig` |

These config types are separate from the input types. `BetaComputerWaitConfig` holds overrides for the `wait` tool, whereas `BetaComputerWaitInput` describes the arguments of a single call to it.